Claude Opus 3, for which model access is granted on request, belongs to a group of six models with a sampling rule for Anthropic's text watermark, the mark on text from supported Claude models. When output must carry the watermark, Claude API requests should omit `temperature`, `top_p`, and `top_k`, since a non-default value for any of them might leave it off. The remaining five models in the group are Claude Opus 4.6, Claude Sonnet 4.6, Claude Opus 4.5, Claude Sonnet 4.5, and Claude Haiku 4.5.